**Q: Someone told me Claude Slides lets you drop in shapes with one key. Which keys, and why do they sometimes do nothing?**

Claude Slides uses T for a text box, R for a rectangle, Shift+R for a rounded rectangle, O for an oval, D for a diamond, L for a line, and Shift+L for a connector, on both Mac and Windows. They work only when you're not typing and focus isn't on the formatting toolbar or in the properties panel, so check those conditions when a key adds nothing.

The new object appears on the slide already selected, and Cmd+Z (Ctrl+Z on Windows) removes it. A new text box opens ready for typing, so press Escape before you undo that one.